**Worked example: a weekly project tracker in Claude Cowork**

Claude Cowork offers agentic capabilities for non-technical knowledge work: a user gives Claude access to local files and lets it complete tasks autonomously. Betty Woods, Scaled Success Lead for Global Programs at Miro, told Anthropic how she applied it to tracking her team's projects.

**Starting point.** The projects were recorded in a Miro table that Woods updated by hand, one line at a time. The job filled over 90 minutes of her Friday mornings, which she said she spent "acting as a historian."

**The automated routine.** Woods set up a scheduled task in Cowork, and by her description it runs as follows.

1. The task starts every Friday morning.
2. Cowork pulls context from the week's Slack DMs, emails, calendar and chat sessions.
3. It suggests updates for the table.
4. Woods spends a few minutes reviewing those suggestions.
5. Cowork then pushes the updates directly to the board. Woods said she took the workflow as far as automation because Cowork integrates directly with Miro.

**Result.** According to Woods, the documentation now takes about 10 minutes. The time she recovered goes to three things: briefs for the next phase of a project, identifying the team's key wins, and solving blockers proactively.

**A related workflow.** Woods keeps a second kind of record with Cowork. She built skills that pull coaching themes and wins out of her internal and external meetings so that she can track them for performance reviews, and she said that Cowork "even acts as my career coach."